**Q: I'm new to the Claude API and just came across the beta Files API. What can I actually do with it?**

The beta Files API of the Claude API provides five operations, and every one of them lives under the `/v1/files` path:

```
POST   /v1/files                    Upload File
GET    /v1/files                    List Files
GET    /v1/files/{file_id}/content  Download File
GET    /v1/files/{file_id}          Get File Metadata
DELETE /v1/files/{file_id}          Delete File
```

Upload File and List Files use the bare `/v1/files` path and differ only in HTTP method. Download File, Get File Metadata and Delete File each act on a single file, so their paths include `{file_id}`, a placeholder for that file's ID.